**A long kiln cycle and a cold cache**

At a ceramics studio, an assistant on the Claude Messages API starts a kiln program through an async tool, then calls the wait tool to hold until the firing report comes in. The long glaze reference in the prompt is cached, yet the cache is gone by the time the report arrives.

A wait that outlasts the prompt cache's lifetime loses the cache. To keep it, the app sends the previous request again before the cache expires, with this setting:

```
max_tokens: 0
```

"Previous request" has a precise meaning here: it is the request that Claude answered with the wait call. Timing matters, since the resend has to happen before expiry. Some requests can't use `max_tokens: 0`, so the developer checks that the studio's request is eligible before depending on this technique.